**I added a Setup hook to Claude Code, but nothing happens when I just type `claude`. Is it broken?**

It's behaving as designed. Hooks are handlers that Claude Code runs automatically at specific points in its lifecycle, and the `Setup` event doesn't fire on every launch. It fires when you start Claude Code with `--init-only`, or when you pass `--init` or `--maintenance` in non-interactive mode, which means together with the `-p` flag:

```bash
claude --init-only
claude -p --init "your prompt"
claude -p --maintenance "your prompt"
```

A plain `claude` launch carries none of these flags, so your `Setup` hook stays idle. For something that should run per session, attach it to the `SessionStart` event.